Family historians upload boxes of transcribed letters to a genealogy service, which slices them into small batches and stitches the summaries together. The developer, currently on Claude Sonnet 4.6 with Priority Tier, wants to know how much room a newer model offers and whether anything would be lost by moving.

Claude Sonnet 5 (`claude-sonnet-5`) launched on June 30, 2026 with a 1M token context window, the amount of text the model can work with in a request, and a maximum of 128k output tokens. Those two numbers set how large a batch of letters and how long a family narrative can be.

The model supported the same set of tools and platform features as Claude Sonnet 4.6, with a single exception: Priority Tier was not available on Claude Sonnet 5. Since this service uses Priority Tier, the migration plan has to account for running without it.